**Q: If a Beta MCP extension changes incompatibly, how does my client notice that the server speaks a different version of it?**

Look at the `revision` string in the extension's settings object. When an Experimental or Beta extension to the Model Context Protocol makes a breaking change, it should add that string, or increment it if one is already there, so that peers can detect a mismatch.

Your client should handle two cases. When `revision` is missing, treat the extension as being at its initial revision. When the peer sends a `revision` your client does not know, your client should not enable the extension. The same guidance applies in the other direction, to a server that receives an unknown `revision` from a client.